Claude Cowork, as shown in Claude Academy's tutorial "Plan a year-end campaign with Claude", raises a flag on tax wording. Before the nonprofit's year-end appeal goes out, Claude marks that wording as something for an accountant to confirm. The confirmation is left to the accountant, and the operations lead running the campaign learns of the flag ahead of sending.